**`super().close()` goes first**

`super().close()` (in TypeScript, `await super.close()`) is the call to the base class's cleanup in a subclass of `BetaAbstractComputerToolset20260801`, the beta computer use class in Anthropic's Python and TypeScript SDKs. If your driver overrides `close()`, make this the first statement. Running it first means no tool call is still using the desktop when you release your own display connection on the next line.

```python
def close(self) -> None:
    super().close()
    self.display.close()
```

`self.display` stands for whatever your driver uses to control the desktop, such as a VNC client or a wrapper around `xdotool`.